Scoring criteria for a Claude Managed Agents outcome (beta) can travel inside the event or live in an uploaded file. For inline markdown, use type `text` with a `content` value. For a Files API upload, use type `file` with a `file_id`. Either object goes in the `rubric` field of `user.define_outcome`, as in this Python event, where `RUBRIC` holds the markdown and `rubric.id` identifies an upload:

```python
event = {
    "type": "user.define_outcome",
    "description": "Build a DCF model for Costco in .xlsx",
    "rubric": {"type": "text", "content": RUBRIC},
    # or: "rubric": {"type": "file", "file_id": rubric.id},
}
```